**We sometimes have the input file before a Claude Managed Agents session exists and sometimes only afterwards. Do those cases need different Java types?**

The call differs, but the file description is shared. In the Anthropic Java SDK's beta API, both routes use a `BetaManagedAgentsFileResourceParams` built from the ID of a file you already uploaded:

```java
var fileParams = BetaManagedAgentsFileResourceParams.builder()
    .fileId(file.id())
    .build();

// Session already open
client.beta().sessions().resources().add(session.id(), ResourceAddParams.builder()
    .betaManagedAgentsFileResourceParams(fileParams)
    .build());
```

When the file is ready up front, give the file params to `.addResource(...)` on `SessionCreateParams.builder()` as you create the session. When it turns up later, call `client.beta().sessions().resources().add(session.id(), ...)` as shown, with the file params wrapped in `ResourceAddParams`. Choose by timing: creation or afterwards.